Two test setups exist for a Claude-based stargazing guide that answers questions about the night sky. One has an elegant structure, but its questions are ones that the app's owner never hears from users. The other is a rough script, and she nods at every example in it.

For an eval (inputs, a way to run the app on them, and a way to grade the outputs), the exact shape matters much less than two reactions from the owner. Looking at the inputs, she should say "yes, those are the cases I care about." Looking at the grades, she should say "yes, that's measuring the right thing." The rough script has earned the first reaction, so her next step is to read its grades and see whether they earn the second.

`/claude-api build-eval` requires her sign-off on these same two things: the inputs and the grading method.